**The advisor tool and planner-like tools**

The advisor tool (`advisor_20260301`, beta on the Claude API) returns a plan from a higher-intelligence model to the executor model running the task. If your agent also exposes planner-like tools, such as a todo list tool, prompt the executor to call the advisor before them so that the advisor's plan funnels into them. Anthropic's suggested system prompt for coding tasks reinforces calling early. The sentence pointing at your particular planner tools is one you add yourself.